**Q: My very first exchange in Claude Code was huge and got rejected as too long. Surely compaction can shrink any conversation?**

There is an exception, and you have hit it. Claude Code cannot compact a conversation that consists of a single exchange. It tells you so with one of two messages:

- `Prompt is too long · this conversation is a single exchange`
- `A single-exchange conversation cannot be compacted`

Both are classed as request errors. If either appears, don't count on compaction, including the `/compact` command, to fix the length problem while the conversation is just one exchange. The limitation holds in the Claude Code CLI, the Desktop app and cloud sessions alike.